The reports that Gareth, a revenue analyst, gets from his agent contain all the facts, good and bad, in one flat list. He still has to decide which item matters, which was the job he hoped to hand off.

Anthropic's Agent SDK workshop addresses this in its account-intelligence breakout with one prompt element, "Don't just summarize — interpret". In the starting `SYSTEM_PROMPT` in `config.py` it reads:

```
Don't just summarize the data — interpret it.
```

Its effect shows on account A-2201, where usage is up 40% while the executive sponsor is leaving. The instruction makes the agent weigh the sponsor signal against the usage signal instead of listing both neutrally. Together with the prompt's lines about interaction history and playbooks, this typically yields the rating "At-risk (despite strong usage)".